**Q: I prepare material for our investment committee. Does Anthropic have a worked example for portfolio work, as opposed to company financials?**

Yes. Portfolio analysis is Use Case 2 in the Claude Cookbook notebook "Claude Skills for financial applications" (October 15, 2025). Using Claude Skills through the Anthropic Python SDK, it develops portfolio analytics workbooks, creates investment committee presentations, and implements risk metrics and rebalancing tools.

The committee deck comes from the PowerPoint Skill (`pptx`). In this call, `create_skills_message` is the notebook's own helper, `client` is the Anthropic client, and `investment_deck_prompt` is the prompt describing the deck:

```python
investment_response, investment_results = create_skills_message(
    client,
    investment_deck_prompt,
    [{"type": "anthropic", "skill_id": "pptx", "version": "latest"}],
    prefix="investment_committee_",
)
```

One experiment the notebook suggests is creating a custom portfolio with different asset classes.